**Controlling when users move to a new model**

An administrator deploying Claude Code to a team may want to choose the moment when everyone switches to a newer model. For deployments on Microsoft Foundry, Amazon Bedrock, Claude Platform on AWS, Google Cloud's Agent Platform, or Claude Models on Google Cloud (Anthropic managed), that control comes from fixing the model versions ahead of the rollout. The practice is called pinning, and it is done by setting environment variables to version-specific model IDs.